**Forum thread: "Is the newer Opus going to cost me more than Claude Opus 4.7?"**

**Question.** My app runs on Claude Opus 4.7 through the Claude API. It caches a large prompt and sometimes generates outputs of around 250K tokens in batches. The model is now marked legacy. I assume that upgrading means paying more. Is that right?

**Accepted answer.** The base rates go down. Claude Opus 5.6, the current Opus model and the one Anthropic suggests you consider moving to, lists $4 for input and $20 for output per million tokens, against $5 and $25 for Claude Opus 4.7. For scale, Claude Fable 5.2 lists $8 / $40, Claude Sonnet 5.6 lists $2 / $10, and Claude Haiku 5.5 starts from $0.10 / $0.50. Every one of these five has a 1M-token context window and a 128K-token output limit on the synchronous Messages API.

Your cached prompt gets cheaper to read as well. Cache reads are priced as a share of base input, and the share depends on the model. Claude Opus 4.7 pays 10%, or $0.50 per million tokens. Claude Opus 5.6 pays 5% of $4, which is $0.20. The 5% rate also applies to Claude Opus 5.5, Claude Sonnet 5.6 and Claude Sonnet 5.5, and a 2.5% rate applies to Claude Fable 5.2, Claude Mythos 5.2, Claude Fable 5.1 and Claude Mythos 5.1.

Check the long outputs before switching. On Claude Opus 4.7, anything beyond 128K tokens depends on a beta: the Message Batches API with the `output-300k-2026-03-24` header, which allows up to 300K. Claude Opus 5.6 isn't among the models named for that header.

Legacy doesn't mean unavailable, so those batch jobs can stay on Claude Opus 4.7 while you evaluate.